# Moving data in Claude Desktop with `claudeAiImport`

The managed configuration key `claudeAiImport` controls how a person's work moves in and out of Claude Desktop. Three of its members matter here: `exportEnabled` for exports, `enabled` for Import, and `automatic3pImport` for the automatic copy. Two releases in November 2026 widened what each path carries.

**Exports.** Version 4.23118.0 (2026-11-05) enlarged the export made with `exportEnabled`. It began to hold attached files, projects and their files, memory, scheduled tasks, saved skills, uploaded plugins, some app preferences and local MCP servers. Any password or API key inside those items goes into the export with them. Two things stay out: sign-ins, and the variable values of the servers.

**Imports.** The same release let Import, with `enabled`, bring those items in from an export made on another device. The user must first confirm that the export is their own. Tasks, plugins and skills do not become active on arrival, because Import delivers them turned off.

**The automatic copy.** Version 5.1231.0 (2026-11-10) changed the copy made with `automatic3pImport`. It began to keep the descriptions and folders of Cowork projects, along with the folders of Cowork sessions. The app connects those folders again without asking the person, so Cowork can read and change the files in them just as it did before the move.

The paths therefore differ in how much the person is involved. Import from another device's export waits for a confirmation of ownership and leaves tasks, plugins and skills switched off. The automatic copy restores Cowork's folder access with no question asked.